**Briefing: adopting `@zoom/videosdk-react`**

*Where the guidance lives.* Anthropic's knowledge-work-plugins GitHub repository hosts a partner-built Claude plugin for Zoom. Its web Video SDK skill contains a React Hooks reference, which presents `@zoom/videosdk-react` as the official React SDK, made up of custom hooks and components for integrating the Zoom Video SDK into React apps.

*What a team needs first.* The reference lists two prerequisites: React 18+, and a Zoom Video SDK account and credentials. Setup takes two commands, and the second one points npm at a release tarball on GitHub:

```bash
npm install @zoom/videosdk
npm install https://github.com/zoom/videosdk-react/releases/download/v0.0.1/zoom-videosdk-react-0.0.1.tgz
```

*Argument order matters when joining.* The `useSession` hook runs a Zoom video session through its whole lifecycle, and it reads its arguments by position:

1. `topic`, the session topic or ID
2. `token`, a JWT used for authentication
3. `userName`, the name shown for the user
4. `sessionPassword`, optional
5. `sessionIdleTimeoutMins`, optional
6. an options object

The reference's complete example passes `undefined` in the fourth and fifth positions in order to reach the options object without a password or a custom timeout.

*Audio has two separate controls.* Interface designs should account for the way `useAudioState()` divides its work. Muting is covered by `isAudioMuted`, `toggleMute` and `setMute`. Starting and stopping audio capture is covered by a different trio, `isCapturingAudio`, `toggleCapture` and `setCapture`.

```tsx
const { 
  isAudioMuted, 
  isCapturingAudio, 
  toggleMute, 
  toggleCapture,
  setMute,
  setCapture
} = useAudioState();
```

The reference's sample gives each concern its own button, labeled "Mute" or "Unmute" in one case and "Start Audio" or "Stop Audio" in the other.